A stdio MCP server's process stops when Claude Code exits, and this matters for any MCP task running on it. An MCP task is a long job that a Model Context Protocol server runs itself. Before you exit Claude Code, let a task on a stdio server finish, or stop it in `/tasks`. The one exception is a server whose documentation says that its tasks continue after it stops. Remote servers behave differently: their tasks keep running after you exit without backgrounding the session.